**Putting a scan result back in force**

If an administrator in a Claude Enterprise organization allowed a skill or plugin version and later decides that was a mistake, the original result from skill and plugin security scanning can be restored. A version that had failed returns to being blocked. Be aware that this is not a rollback: a previous version that the allowed update replaced isn't restored. Open the item's page in **Organization settings**, the one used to allow it, choose **Revoke**, and then choose **Remove allow**.